**Song Generator plugin by MegaScenes: it ships one connector and one skill, correct?**

Correct. The Song Generator plugin in the Claude marketplace includes two components. The first is a connector named Song Generator Megascenes, which connects to megascenes.com. The second is a skill named `vocal-accompaniment-megascenes`, a set of instructions for use when a person wants to mix their own voice recording with accompaniment audio and adjust levels. The connector provides the link to megascenes.com, while the skill covers creating the finished file with MegaScenes and passing its file link back to the person. MegaScenes makes the plugin, and finished mixes are saved in the person's MegaScenes library.